**Walkthrough: from user feedback to prototype with agents at Rakuten**

Yusuke Kaji, Rakuten's General Manager of AI for Business, described to Anthropic how work moved through Rakuten's agents, which are built on Claude Managed Agents. The setting was a set of integrations with Slack, Microsoft Teams and Rakuten's own Kanban-style task system, where people create and assign tasks to agents and share the workspace and artifacts with colleagues. Kaji noted that support for multiple environments in Managed Agents gave each use case its own workspace.

In one Rakuten product, the feedback loop ran in four steps:

1. An agent chatted with users to learn their needs and pain points, then created tickets.
2. Another agent or a human colleague triaged the tickets.
3. When Rakuten decided to take a ticket on, the team worked with agents to finalize the PRD (product requirements document), wireframe or prototype.
4. The team iterated quickly until its success criteria were met.

People directed this kind of work the way a strong leader guides a team, Kaji said. One colleague regularly spawned several agents in parallel, assigning market research to one and data analysis to another. Meanwhile that colleague reviewed what long-running agents had produced overnight, gave concrete feedback in real time and coordinated the results into a final deck.

Agents able to work for hours also changed the assignments themselves. Rakuten used to split work into well-defined chunks; it now shared the objective or end state and let the agent decide the tasks. Kaji called this the biggest change, "we delegate goals, not tasks," and said it allowed more hypotheses to be validated with less cost and time.